**`workspaces.update` for attaching a CMEK**

`client.organization.workspaces.update` is the Python SDK method that attaches a customer-managed encryption key (CMEK) to a Claude Platform workspace through the Admin API. It takes the workspace ID, which starts with `wrkspc_`, and the external key ID as `external_key_id`. The response reports the attached key's ID in `external_key_id`. Warning: attaching can't be undone, and Anthropic can't recover the protected data if the key is deleted.

```python
client = anthropic.Anthropic()

workspace = client.organization.workspaces.update(
    "<workspace-id>", external_key_id="ekey_<id>"
)
print(f"id: {workspace.id}")
```